**Why the bucket file can say less than the API**

*Q: I figured the file in our Case bucket was a mirror of what the API returns, so we only built the bucket reader. Are we missing anything when a case closes?*

You can miss the reason for the close. Enterprise Frontier Safeguards (beta) lets you read a Safety Case, Anthropic's request to investigate a set of messages, in two ways. One is the JSON file under `review-cases/`, where `status.reason` can be `null` on a closed Safety Case, even if Anthropic has your response. The other is the Safety Cases API, which on Claude Platform always gives a reason. Your bucket reader is sufficient whenever `status.reason.type` is `responded`, since that confirms receipt. For a `null` reason, add a lookup through the Safety Cases API.